Tired of rewriting AI-generated code by hand and feeding the model examples before it does what she asked, a freelance web developer looks for testimony from engineers who built a product on these models. Philipp Spiess, a software engineer at Sourcegraph, gave his assessment in Anthropic's case study about Cody, Sourcegraph's AI coding assistant. "Claude 3 models excel at following instructions, generating production-ready code without requiring manual intervention or code snippets," he said. His remarks cover both of her complaints: manual fixes and supplied snippets. Spiess added, "We're confident that it effectively meets developers' needs and propels their projects forward." The claim is Spiess's own and concerns the Claude 3 models (Haiku, Sonnet and Opus), which Sourcegraph made accessible on every Cody plan in 2024.